**Q: An older keybindings setup I copied from a teammate has a `Doctor` block with `doctor:fix` in it. Isn't that how you bind keys for Claude Code's /doctor screen?**

That was the case in earlier versions. Before Claude Code v2.1.205, a keybinding context named `Doctor` and an action named `doctor:fix` existed for the `/doctor` diagnostics screen. A context is the label in `~/.claude/keybindings.json` that says where a block of bindings applies, and an action is what a keystroke triggers.

Both names belong to releases before v2.1.205, and neither is among the contexts and actions that current Claude Code offers. If you run v2.1.205 or later, treat that block as a leftover from the older versions.